Students using a homework tutor built on the Claude API often go quiet for a while to work a problem, then come back with a question. The developer already has prompt caching on, yet costs look higher on the turns that follow those breaks.

The setting to examine is the cache duration. The default is 5 minutes, and a 1-hour duration is available with no quality cost. Writes to the 1-hour cache bill at 2x the input price, against 1.25x for 5-minute writes, so the longer duration pays only when enough turns come after a pause.

Anthropic measured two cases. With 1 turn in 10 following a pause, the 5-minute default cost 54% more than the 1-hour duration. With 1 turn in 20, the two cost about the same. The developer should count the gaps between requests in the tutor's logs and choose from that ratio.